**Q: I heard that Opus started showing some kind of reasoning markup in its output around the tool use launch. Is that true, and what was it for?**

That's true. On May 30, 2024, Anthropic announced that Opus, a model in the Claude 3 family, would now include `<thinking>` tags in its outputs. The change came with the general availability of tool use, the feature that lets Claude interact with external tools and APIs. Anthropic explained that many developers had used Opus during the tool use beta to build sophisticated user-facing assistants, and the tags were meant to enhance that experience further. They had two stated purposes: clarifying Claude's reasoning and simplifying the debugging process for developers.